**Q: Months of Claude API traffic and our `anthropic_access` query still returns no rows. My guess is that safety screening was switched off for us. Right?**

That guess doesn't follow from the result. `anthropic_access` events, which Access Transparency writes to the Compliance API Activity Feed, record human views only. Anthropic's automated safety systems and classifiers keep processing your content as part of normal operation, and that processing never produces an `anthropic_access` event.

An empty feed tells you that no human at Anthropic viewed your covered content. It does not tell you that the content went unprocessed. The single event that automated processing can initiate is `cmek_preserve`, which records that content was preserved beyond the standard retention window.